**Read about traffic separation before accepting ZDR terms**

On the models covered by Claude Platform's eligibility check, customers of yours who aren't eligible for zero data retention (ZDR) must be on standard data retention. An acceptance made too soon can break that rule by extending ZDR to them. For that reason, learn how to separate eligible traffic from other traffic first. Only after that review should your company accept the **Platform Zero Data Retention terms**.